In Claude API code, `cache_control` signals that prompt caching is in use. Four practical topics about it are gathered at `https://platform.claude.com/docs/en/build-with-claude/prompt-caching.md`: how `cache_control` is used, which cache durations exist, what pricing benefits caching brings, and examples of implementing it. A developer who meets `cache_control` in an existing project can start from that address to understand it.